**More than a bug fixer**

*We used Claude's text editor tool once to fix a syntax error and shelved it. Is it only good for debugging?*

Debugging is one use among several. The text editor tool lets Claude work directly with your code base through the Messages API, viewing and modifying files instead of only suggesting changes. You could build it into your development tools or IDE, or set up a code review system in which Claude reviews code and makes improvements. Your one-off fix could grow into a debugging assistant that helps diagnose and repair issues. File format conversion is another option, with Claude helping turn files from one format into another, and so are workflows in which Claude documents your code automatically.